`egress.gateway_listen` (`CMA_EGRESS__GATEWAY_LISTEN`) sets the address of a second listener on a self-hosted Claude Managed Agents server. This listener serves the egress gateway, the proxy that sandboxes use to reach allowed public hosts, and nothing else. The default address is `:8410`, which listens on every interface. Set the key only together with `egress.gateway_enabled: true`, since the server otherwise doesn't start.